The Claude Developer Platform is described by Anthropic as "One platform to build, test, and iterate on your AI deployment." On its customer support solutions page, Anthropic names three resources for developers building support agents: pre-built cookbooks and guides for building faster, the Workbench for improving and evaluating prompts, and prompt caching for optimizing intelligence and cost.